triage-nda, a skill in the Legal plugin of Anthropic's anthropics/knowledge-work-plugins repository, names three situations in which it should be used. The first is when a new non-disclosure agreement (NDA) arrives from sales or business development. The second is when screening an NDA for embedded non-solicits, non-competes or missing carveouts, meaning absent exclusions from the confidentiality obligations. The third is when deciding whether an NDA can be signed under standard delegation.